Priya leads a small team building an agent that reconciles supplier invoices. The job runs for hours, and partway through, the agent runs out of room for its own history. She wants to know whether Anthropic has shipped anything aimed at this.

On September 29, 2025, Anthropic introduced two capabilities for managing agents' context on the Claude Developer Platform: context editing and the memory tool. Context editing clears stale tool calls and results from the context window as token limits approach. The memory tool lets Claude keep information in files outside that window.

Anthropic said that with Claude Sonnet 4.5, its latest model at the time, the two capabilities let developers build agents that handle long-running tasks at higher performance, without hitting context limits or losing critical information. For Priya's invoice agent, one feature frees space and the other keeps what matters.